`litigation-legal` is a plugin in Anthropic's claude-for-legal GitHub repository. The preamble of its `/cold-start-interview` setup skill describes it as being "for people who work litigation — managing a portfolio of matters in-house, drafting briefs and doing discovery at a firm, or both as a solo practitioner." For anyone whose area is something else, the same preamble asks "Not your area?" and points to the command `/legal-builder-hub:related-skills-surfacer`.